Keeping CRM records organized with comments and tags, linking related contacts, and finding users, teams and workspaces across an organization are all tasks that can be done from inside Claude. A wealth management firm's own custom objects and custom fields can be used there as well. The Claude marketplace connector that provides these abilities is Wealthbox, which connects to the CRM of the same name built for financial advisors.